**Headers for Get External Storage (Claude API, beta)**

Get External Storage, `GET /v1/organizations/external_storage/{external_storage_id}`, is part of the Claude API's beta organization API and retrieves one organization-owned storage bucket record. It takes two Anthropic headers. `anthropic-version` is an optional string. `anthropic-beta` is an array of beta names. Anthropic's example requests, both for the Claude API and for Claude Platform on AWS, send these values:

```
anthropic-version: 2026-10-21
anthropic-beta: efs-2026-10-01
```